# Fill in the blanks: creating a custom skill

This drill covers custom skills for Claude Managed Agents (beta), which are skills you write yourself and upload to your workspace. It follows the Skills API route, which Amazon Bedrock does not use, since agents there get skills from folders. Complete each blank before reading the key.

1. A custom skill is a directory that contains a file called ______, along with any supporting files.
2. The directory can be uploaded as a ______ or as individual files.
3. The bundle goes directly to the ______ API and not through the ______ API.
4. In the Python SDK, the helper ______ from `anthropic.lib` supplies the `files` argument from a local directory.
5. If `display_name` is left out, the display name is taken from the ______ field in `SKILL.md`.
6. An explicit `display_name` may be up to ______ characters long.
7. Java and PHP spell that field ______, while C# and Go spell it ______.

**Key**

1. `SKILL.md`
2. zip archive
3. Skills, Files
4. `files_from_dir`
5. `name`
6. 255, and the value does not have to be unique within the workspace
7. `displayName`, `DisplayName`

The Python script below puts answers 3 to 5 into practice. It uploads the directory `example_skill` with no display name and prints the two identifiers that come back.

```python
import anthropic
from anthropic.lib import files_from_dir

client = anthropic.Anthropic()

skill = client.skills.create(
    files=files_from_dir("example_skill"),
)

print(skill.id)
print(skill.latest_version_id)
```

The first printed value is the `skill_*` ID used to attach the skill to an agent. It goes in the `skill_id` field, which Java writes as `skillId`, PHP as `skillID`, and C# and Go as `SkillID`.